**Zoom's Windows sample applications and where to begin**

The Zoom plugin, a partner-built Claude plugin in Anthropic's knowledge-work-plugins repository, helps with planning, building and debugging Zoom integrations. Its Video SDK Windows skill carries a reference guide to the official sample applications that Zoom provides for the Video SDK on Windows. The samples themselves are in a separate repository: https://github.com/zoom/videosdk-windows-rawdata-sample.

The guide does not treat the samples as equal entry points. It recommends an order of study with five stops. A developer begins with VSDK_SkeletonDemo, moves to video capture in VSDK_getRawVideo, then to audio capture in VSDK_getRawAudio, and finishes with the two injection samples, VSDK_sendRawVideo for video and VSDK_sendRawAudio for audio. Capture means reading media out of a session, and injection means sending custom media into one.

VSDK_SkeletonDemo comes first because it is the simplest starting point, holding the minimal code needed to join a session. Five things are shown in it: initializing the SDK, authenticating with a JWT (JSON Web Token), joining and leaving a session, running the Windows message loop, and implementing a basic delegate, the object that is registered with the SDK to receive its callbacks.

Several samples lie outside the five-step path and cover single features. VSDK_CloudRecording starts and stops cloud recording. VSDK_ServiceQuality reports network statistics for quality monitoring. VSDK_TranscriptionAndTranslation handles live transcription and real-time captions. VSDK_RTMSDemo shows RTMS integration, which the guide describes as real-time messaging. At the opposite end from the skeleton is VSDK_DuilibDemo2, a full UI demo that forms a complete GUI application.